Five minutes before a meeting, a deputy general counsel at a retailer realizes she can't recall the latest on a product liability suit that an outside firm is running. Rereading the whole file is out of the question.

Anthropic's claude-for-legal repository has a skill aimed at this gap: `matter-briefing`, part of the litigation-legal plugin. Its stated purpose is to give counsel a clean read on one matter "in the time it takes to walk to a conference room." That read has four parts: current posture, what's changed, what's next, and what's worth reconsidering.

She types `/matter-briefing` with the suit's slug, the short name the matter is logged under. The skill has Claude read the matter's log row, intake narrative and event history, plus the team's risk calibration, and produce the briefing. The plugin is built for counsel who own many matters at once, most of them run by outside firms.